`org_claude_code_data_sharing_disabled` and `org_claude_code_data_sharing_enabled` are a pair of activity types in the Claude Compliance API feed at `GET /v1/compliance/activities`. The first records that an organization's Claude Code data sharing was disabled, and the second records that it was enabled. Both share one shape: an `actor`, along with optional `current_value` and `previous_value` fields that hold a boolean or null. The response objects are named `OrgClaudeCodeDataSharingDisabled` and `OrgClaudeCodeDataSharingEnabled`.